Admins receive a notification when spending on Claude in Slack reaches 75% of a limit and another at 95%. Those alerts cover any limit in Claude Tag (beta, Team and Enterprise plans): the hard organization-wide cap, which total spend over all channels cannot pass, and the limits placed on single channels in addition to it. A newly added channel starts with a default limit. Primary Owners and Owners set these in the admin console's usage settings.